**I'm new to administering Claude Tag. I tried adding a channel manager and got a confirmation prompt about Custom roles. Can I just click through?**

Read it first. Adding someone as a channel manager can move that member to Custom roles, and that move can remove other access they have. The Claude Code 2.1.295 release of October 8, 2026 added a confirmation in Claude Tag admin settings that appears before the move happens. When you see it, check what access the member currently holds, and confirm only if you accept that they may lose some of it.